**Which tools in the Canva connector look up an existing design and read what's in it?**

Six of the tools in the Canva connector for Claude serve for finding and reading Canva designs:

```
search-designs
get-design
get-design-pages
get-design-content
search
fetch
```

Four of the names mention designs explicitly. One of these is a search tool, `search-designs`, and the other three begin with `get-design`, covering the design itself, its pages and its content. The remaining two, `search` and `fetch`, have short generic names. Note that `search` and `search-designs` appear as two separate entries in the connector's tool list in the Claude marketplace, which contains 17 tools in total.